To learn what counts as material to a legal team, eight kinds of regulatory event are put to the user one by one: final rules, NPRMs (proposed rules) open for comment, in-sector enforcement actions, out-of-sector enforcement over conduct the user also engages in, speeches by commissioners that signal priorities, blog posts from the agency, settlements without an admission of wrongdoing, and new guidance that is sub-regulatory and not binding. Every kind gets one of three answers: know immediately, see it in a weekly digest, or skip it. Those answers form the materiality threshold in `/regulatory-legal:cold-start-interview`, part of Anthropic's claude-for-legal repository.